# Administrator FAQ for Claude Platform on AWS

Claude Platform on AWS is run by Anthropic, with access control and billing handled through AWS. These answers cover administrative tasks that involve AWS IAM, the Admin API, and the Claude Console.

**Can I manage members with the Admin API?**
Parts of the Admin API are not available on this platform, and organization membership is managed with AWS IAM.

**How do I add a user to one workspace?**
There is no workspace member management for adding or removing users. Grant or deny access with an AWS IAM policy on the workspace ARN.

**Where is Claude Code usage reported?**
It appears in the general usage view. The platform has no dedicated screen for it, no Claude Code Analytics API, and no Claude Code workspace with automatic rate limits.

**Why is the HIPAA compliance card missing from the Claude Console?**
Enabling HIPAA readiness has three requirements: the Admin role, an active private offer for Claude Platform on AWS, and an organization with no Zero Data Retention (ZDR) arrangement. The card may need a day or more to show up once the offer is accepted. If it still isn't there, or a requirement is unmet, ask your Anthropic account representative or the sales team.

**Who gets the record when we accept the Business Associate Agreement (BAA)?**
Anthropic sends it to the email address from account setup. One additional address in that domain can be entered ahead of acceptance, unless the setup address belongs to a public email provider.

**The BAA record never arrived. What now?**
Anthropic might skip the email when any workspace has a customer-managed encryption key. Download the BAA from the **HIPAA compliance** card.